HIPAA-ready organizations can now enroll in centralized management, the Claude feature that puts a parent organization in charge of domains, single sign-on, directory sync (SCIM) and related security settings. Their enrollment has a condition: the organization's Primary Owner must approve it. Anthropic announced this when centralized management became generally available.